**Q: Am I right that per-client matter separation in the commercial-legal plugin isn't turned on unless you set it up that way?**

Yes. In the commercial-legal plugin of Anthropic's claude-for-legal repository, matter workspaces, which keep one client's or engagement's context apart from the others, are off by default. In-house users run at practice level only. There are two ways for workspaces to come on. They turn on at cold-start, the plugin's first-run interview, for users in private practice. They can also be enabled by editing the `## Matter workspaces` section in the practice-level CLAUDE.md, the file that holds the practice profile.